Zero data retention, abbreviated ZDR, stays unavailable when a Claude Managed Agents session runs its tools in a self-hosted sandbox (beta). Self-hosting relocates tool execution to your infrastructure, but Anthropic still runs the agent, and tool inputs and outputs still flow to Managed Agents on Anthropic's side so the model can decide what to do next. The status is "Not eligible", with a single exception: self-hosted Managed Agents under Legacy ZDR.